**The key in my `.env` file is definitely right now, I've checked it twice, but `upstream` still shows `failed`. Self-hosted Claude Managed Agents on Compose. What else could feed it a bad key?**

Your shell could. A failed `upstream` check in a `not_ready` readiness answer means the Claude API rejected your Claude API key, and the key that reached the server may not be the one in `.env`. When the shell sets `ANTHROPIC_API_KEY`, Docker Compose uses the shell's value in preference to the file's, so correcting the file alone may leave the check failing.

Clear the variable and then bring the stack up again:

```bash
unset ANTHROPIC_API_KEY
docker compose up -d
```

Do this in the terminal you keep for `docker compose`, where `ANTHROPIC_BASE_URL` isn't set to `http://127.0.0.1:8400`.